A news aggregator routes all its monitoring data through a gateway that accepts traces on a nonstandard path. The developer connecting Claude API traces realizes the API will append `/v1/traces` to her base address, and her gateway does not receive traces there.

A Claude API OpenTelemetry destination, the Console configuration that says where spans are delivered, has an optional field for this case. **Traces endpoint URL** sits under **Advanced** in the **Traces** section and takes the full URL of the platform's traces endpoint:

```
https://gateway.example.com/custom/traces
```

Once it is set, the API uses this URL in place of the **OTLP endpoint URL** plus `/v1/traces`. One restriction applies: both URLs must share a host. With the value above, her **OTLP endpoint URL** also has to be on `gateway.example.com`, for example `https://gateway.example.com/otlp`.